Correspondence games on a chess-coaching site last for weeks, and the coaching model asks a second model about critical positions. The developer is moving the coach to Claude Fable 5.2 and has changed one model name so far.

There are two to change. With the advisor tool (beta), moving the executor, the model doing the work, to Claude Fable 5.2 means also setting `model` in the advisor tool definition to `claude-fable-5-2` or `claude-mythos-5-2`. A Claude Managed Agents agent's advisor needs the same update when the agent's model changes.

Timing matters for games in progress. Changing the advisor tool's `model` edits `tools`, so a request that sends earlier thinking blocks back afterward fails the prefix check, which catches mid-conversation edits. It returns a 400 error unless `prefix_mismatch_behavior` is `"drop_block"`, which requires the `thinking-binding-controls-2026-08-01` beta header. Applying the change only to new games avoids this.